Quality lead Mei-Ling wants to know whether the automated reviewer raised more serious problems than usual during the two weeks when her team rewrote its checkout flow. So far she has pasted review comments into a document and sorted them by how bad they sound.

Claude Code Review assigns its findings a severity level, and its analytics dashboard counts them that way. At claude.ai/analytics/code-review, the **Code Review findings** section shows a daily count of findings by severity level. Mei-Ling selects a time range covering the rewrite and compares the days.

One condition shapes the numbers: the findings come from reviews that Claude posted over the selected time range. To see how many pull requests were reviewed on those same days, she can read the **PRs reviewed by Code Review** section, which is also a daily count.